**Q: If Anthropic runs the models, what is AWS even doing in Claude Platform on AWS?**

AWS supplies three pieces:

1. The authentication layer. Requests are authenticated with SigV4 (AWS request signing) or with an API key.
2. Access control, which is based on AWS IAM.
3. Billing integration, which goes through AWS Marketplace.

Think of it as a commercial integration: AWS is the route by which you get access and pay. Operating the models is Anthropic's job, and Claude runs on Anthropic-managed infrastructure. When you draw your architecture diagram, put identity, permissions and the invoice on the AWS side, and put operation of the Claude models on the Anthropic side.